**We'd like separate Claude orgs for staging and production. I was told that means setting up SSO twice and that only one org can sit under our Enterprise account. True?**

Neither claim is right. One Claude Enterprise parent organization can have many organizations linked beneath it, both claude.ai and Claude Console ones. A production and staging split is a typical example.

The linked organizations share identity, SSO, and SCIM. Other things stay separate: every linked organization has its own billing, members, projects, and API keys. Your staging organization would therefore use the same sign-on as production while keeping a distinct member list, bill, and set of keys. With the Compliance API, you can list the linked organizations using a single key.